**Q: I noticed `deployments` and `deployment_runs` under `client.beta` in the Claude SDK. Are those for shipping an agent to production?**

They belong to scheduled deployments, the Claude Managed Agents (beta) feature for running an agent on a recurring cron schedule, such as a weekly dependency check. The feature involves two kinds of object, deployments and deployment runs.

A deployment can be paused, and there is also an auto-pause, so a schedule may stop without you pausing it by hand. To limit what recurring work costs, give it a deployment budget. Calls on `client.beta.deployments.*` and `client.beta.deployment_runs.*` get the `managed-agents-2026-04-01` beta header from the SDK automatically.